**Q: I have catalog shots of my products and a photo of someone wearing one. Can Claude tell me which product it is?**

Claude can identify an object from examples supplied in the prompt. You pass reference images, such as your catalog shots, together with the target image in a Claude Messages API request, and Claude uses the information in the references to answer questions about the target. The Claude Cookbook's vision notebook (published May 8, 2024, model set to `claude-opus-5-5`) calls this object identification from examples. Its demonstration supplied three images of different pant types plus a fourth photo to identify. Claude answered that the fourth appeared to show the Italian Melton Officer pants from the second product image, basing the match on the fabric's texture and drape.